`/deep-research` became a manual-only command in Claude Code 2.1.218, released on July 22, 2026. After that release it started only when it was invoked manually. Claude no longer launched it on its own, so a user who wanted a deep research run had to start one directly:

```
/deep-research
```